A ferry operator prototyped a timetable-checking assistant in Python and is now porting it twice: to C# for the ticket office and to PHP for the public site. The developer needs the name of the approved-sites list in each language.

In Claude Managed Agents (beta), that list belongs to the networking settings of the environment, the configuration that defines an agent's sandbox. Its spelling depends on the Anthropic SDK:

| SDK | Name |
| --- | --- |
| Python | `allowed_hosts` |
| Java, PHP | `allowedHosts` |
| C#, Go | `AllowedHosts` |

The ticket-office port therefore uses `AllowedHosts` with a capital first letter, and the PHP port uses `allowedHosts`. Both ports need the list filled in. Under `limited` networking it also applies to web search and web fetch, even though they run outside the sandbox, and with no hosts listed those tools return no pages or search results.